**Running Terraform from my laptop with a login, no keys. Do I need any special scope when I sign in?**

That depends on what you're managing with the Anthropic Terraform provider on the Claude API.

For Claude Managed Agents resources (agents, environments, vaults, deployments, skills, memory), the login's default scopes are the right ones. For organization resources, such as workspaces, workspace members, service accounts and federation rules, sign in with `--scope org:admin`.

The catch is that `--scope org:admin` replaces the default scopes instead of adding to them, so that sign-in gives up the scopes that Managed Agents resources rely on. A login whose only scope is `org:admin` is also organization-level, which means its provider block can't set `workspace_id`. In both cases the login acts with your own role.